Where did the token go? A developer of a gardening-advice app gave spiffe-helper the file name `token` and searched the working directory without finding it. spiffe-helper is the utility that fetches a JWT-SVID, SPIRE's signed identity token, and keeps it refreshed so the app can use Workload Identity Federation with the Claude API.

The file is written under `cert_dir`. A `helper.conf` for Anthropic looks like this:

```text
agent_address = "/run/spire/sockets/agent.sock"
cert_dir      = "/var/run/secrets/anthropic.com"
daemon_mode   = true

jwt_svids = [{
    jwt_audience       = "https://api.anthropic.com"
    jwt_svid_file_name = "token"
}]
```

Joining `cert_dir` and `jwt_svid_file_name` gives `/var/run/secrets/anthropic.com/token`. `agent_address` locates the SPIRE Agent socket, `daemon_mode = true` restates the default, and `jwt_audience` must be `https://api.anthropic.com`.